Add > Add marketplace on the Claude plugins page accepts several Git hosts when users add a marketplace (a Git repository of plugins) for themselves. GitHub and GitHub Enterprise repositories work. GitLab and Bitbucket repositories work when they are public. Plugins that an organization distributes from its own repositories follow a different path and come through organization settings.